An aquarium wants its exhibit-guide iPhone app to call Claude without a bundled API key, and the lone developer asks for a checklist. The feature is App Attest, which authenticates genuine iOS and macOS installations to the Claude API. She needs the Apple Developer Team ID and the admin role in the Claude Console organization.

1. In Xcode, add the **App Attest** capability to the app target under **Signing & Capabilities**.
2. Open `platform.claude.com/keys/app-integrations`, click **Create app integration**, and enter a name, the workspace to bill, the Team ID and the bundle IDs.
3. Copy the client ID (`clid_...`) from the integration's **Overview** tab.
4. Pass that ID to `.appAttest(clientID:)` in the app.

The last step uses the Claude for Foundation Models Swift package, which is in beta and requires the OS 27 betas.